**A user toggles "newest first" mid-scroll and my next fetch fails. Can't a cursor simply continue in the other direction?**

*I assumed the token only marks a position in the list.*

It marks more than a position. On Claude Managed Agents (beta) list endpoints that support sorting, a cursor encodes the `order` (`asc` or `desc`) of the request that produced it. Sending that cursor in `page` with a different `order` returns 400.

```
Request 1: ?order=asc                                 -> returns next_page
Request 2: ?order=asc&page=<next_page from request 1>  -> accepted
Request 3: ?order=desc&page=<next_page from request 1> -> 400
```

Hold `order` fixed for as long as you reuse cursors from one listing. When the user flips the toggle, discard the stored cursor and begin a fresh listing with the new `order` and no `page` value.